Trying the sample `hello-mcp` server through a manually provisioned MCP tunnel (research preview on Claude Platform) means telling Anthropic's Helm chart to skip setup, where the token and certificate Secrets are, what the domain is, and where to route:

```yaml
setup:
  enabled: false
external:
  tunnelTokenSecretName: mcp-tunnel-token
  serverCertSecretName: mcp-tunnel-cert
gateway:
  config:
    tunnel_domain: YOUR_TUNNEL_DOMAIN_HERE
    routes:
      echo: http://hello-mcp:9000
```

A real server would get a route such as `docs: http://docs-mcp.internal:8080`. These keys are edited in the defaults file that `helm show values` writes:

```bash
helm show values \
  oci://us-docker.pkg.dev/anthropic-public-registry/charts/mcp-tunnel \
  --version 2.1.0 > values.yaml
```